**I thought whatever we most recently told Claude to remember always wins. If channel memory and Channel instructions disagree, which one counts?**

Channel instructions rank higher. In Claude Tag (Claude in Slack), channel memory is what people in a channel tell Claude and ask it to remember, while Channel instructions are the standing guidance written in the **Channel instructions** field of the channel's Configure page. The instructions outrank the memory, so a rule that needs to hold belongs in that field. They don't replace what an admin has set more widely, though: Channel instructions sit alongside any instructions an admin has written for the workspace or organization. Members can edit the field unless an admin has restricted editing.